Searching a Claude Enterprise session export for token counts, cost, terminal type, or workspace paths turns up no such metadata, whether the records came from the local or the remote session endpoints of the Compliance API. For Cowork and Claude Code, all four are supplied by OpenTelemetry logging, the option that streams data to your own OTLP collector. When only tokens and cost are needed, the Claude Enterprise Analytics API can provide them as well.